NetSuite is treated as a ledger of record by `month-end-prep`, the month-end reconciliation skill in Anthropic's small-business plugin. The skill describes NetSuite as common at the larger end of the small-business segment. Two inputs to the close, the profit and loss report (P&L) and the register, are supplied by NetSuite reports and SuiteQL. The NetSuite mapping is in the skill's `reference/v2_sources.md` file.